In the `tres-wallets-upload` skill (TRES Finance plugin for Claude Code), the address table for on-chain wallets sets these rules for four networks. A BITCOIN address is accepted as P2PKH (`1...`), P2SH (`3...`) or Bech32 (`bc1...`), at 25–62 characters. A SOLANA address is Base58 of 32–44 characters. SOLANA, TRON and TEZOS each have a regex:

```
SOLANA  ^[1-9A-HJ-NP-Za-km-z]{32,44}$
TRON    ^T[1-9A-HJ-NP-Za-km-z]{33}$
TEZOS   ^tz[123][1-9A-HJ-NP-Za-km-z]{33}$
```